An `undefined` value in `err.status` tells you something specific in the Anthropic TypeScript SDK: there was no response to take a status from. `err.headers` is `undefined` in that case too. When the Claude API did answer with a 4xx or 5xx error, the two properties carry that response's status and headers, so `err.headers?.get("retry-after")` reads the `retry-after` header. Error responses and failures to connect both surface as a subclass of `Anthropic.APIError`.

```typescript
function describe(err: unknown) {
  if (err instanceof Anthropic.APIError) {
    return err.status === undefined ? "no response" : `status ${err.status}`;
  }
  return "other error";
}
```